**Diagnosing a 400 or 403 when creating an external key**

When a beta Claude API request to `POST /v1/organizations/external_keys` fails, look in the response body at `error.details.error_code`. The failure may be one of the general HTTP errors shared by all methods, or one of two codes particular to Create External Key. With a 403 status that code is `sandbox_egress_restricted`, and with a 400 status it is `user_profile_not_found`.